**Worked example: a documentation review before a breaking release**

Suppose an author is about to release a version of a Claude Code slash command that changes its argument order. The command-development skill in the plugin-dev plugin (anthropics/claude-plugins-official) has a twelve-item documentation checklist to run before releasing a command, and a sample changelog comment to model entries on.

The review starts in the frontmatter, the YAML block at the top of the command file. The description must be clear, and `argument-hint` must document all arguments. The author then confirms that usage examples appear in comments, common use cases are shown, error messages are helpful, requirements are documented and related commands are listed.

Next come the maintained changelog and the updated version number. The skill's sample marks incompatible changes with a "BREAKING:" prefix:

```
  v2.0.0 (2025-01-01):
    - BREAKING: Changed argument order
    - BREAKING: Removed deprecated --old-flag
```

Its migration notes set `Old: /command arg1 arg2 --old-flag` beside `New: /command arg2 arg1` and name `--new-flag` as the replacement for the removed flag. For a flag that is on its way out, the sample's warning gives the version of deprecation, the version of removal and the alternative:

```
DEPRECATION WARNINGS:
  - The --legacy-mode flag is deprecated as of v2.1.0
  - Will be removed in v3.0.0 (estimated 2025-06-01)
  - Use --modern-mode instead
```

Known issues are listed by number with a workaround or a planned fix. In the sample, #123 has the `--stream` flag as a workaround and #456 has a fix planned for v2.2.0.

Three items remain: the README is created or updated, the examples actually work, and the troubleshooting section is complete. The skill's stated reason for this effort is that good documentation makes commands self-service, lowering the support burden and improving user experience.